**Spotting deprecated models in Google-managed Claude code**

A code review that looks for deprecated models in calls to Claude Models on Google Cloud (Google managed) can search for four strings. Two share the date `@20250514`: `claude-opus-4@20250514` is Claude Opus 4 and `claude-sonnet-4@20250514` is Claude Sonnet 4. The remaining two are `claude-opus-4-1@20250805`, which is Claude Opus 4.1, and `claude-opus-4-5@20251101`, which is Claude Opus 4.5. All four Agent Platform IDs join the model name and the date with an `@` sign.